# How to fetch a Managed Agents session thread on Amazon Bedrock with curl

These steps call Get Session Thread (Amazon Bedrock), an endpoint of the Claude API's beta Managed Agents interface. A thread is an execution thread within a session.

**1. Set the variables.** The command reads `AWS_REGION`, `AWS_ACCESS_KEY_ID`, `AWS_SECRET_ACCESS_KEY`, `AWS_SESSION_TOKEN`, `SESSION_ID` and `THREAD_ID`.

**2. Send the request.**

```bash
curl https://bedrock.$AWS_REGION.amazonaws.com/anthropic/v1/sessions/$SESSION_ID/threads/$THREAD_ID \
    -H 'anthropic-version: 2026-10-21' \
    -H 'anthropic-beta: managed-agents-2026-04-01' \
    --aws-sigv4 "aws:amz:$AWS_REGION:bedrock" \
    --user "$AWS_ACCESS_KEY_ID:$AWS_SECRET_ACCESS_KEY" \
    -H "x-amz-security-token: $AWS_SESSION_TOKEN"
```

The request goes to the regional Bedrock host, `bedrock.$AWS_REGION.amazonaws.com`. The region shows up a second time in the `--aws-sigv4` argument, which makes curl authenticate with AWS Signature Version 4. The access key ID and secret access key go in `--user`, joined by a colon, and the session token travels in the `x-amz-security-token` header.

The two Anthropic headers are both optional. `anthropic-version` is a string, here `2026-10-21`. `anthropic-beta` is an array of AnthropicBeta values, here the single value `managed-agents-2026-04-01`.

**3. Read the result.** Anthropic's example 200 response is a JSON object with eleven top-level fields: `id`, `agent`, `archived_at`, `created_at`, `parent_thread_id`, `session_id`, `stats`, `status`, `type`, `updated_at` and `usage`. In that example, `type` is `"session_thread"` and `status` is `"idle"`. Comparing the returned `id` and `session_id` with your `THREAD_ID` and `SESSION_ID` confirms which thread came back.